**Do I have to write the system prompt for my plugin's agent by hand, or does the plugin-dev workflow help with that?**

The workflow generates it. In Phase 5 of `/plugin-dev:create-plugin`, a command in the plugin-dev plugin for Claude Code, Claude hands the agent-creator agent a description of what your agent should do. Agent-creator produces three things: an identifier, a whenToUse with examples, and a systemPrompt. Claude then creates the agent's markdown file with frontmatter and the system prompt, and adds an appropriate model, color and tools. The last step for each agent is validation with the validate-agent.sh script.